Replacing a running AI agent instead of modifying it is one element of the strictest approach to protecting agent configurations. The other elements are shipping agents as immutable images and using attestation to verify an image's integrity before it executes. Anthropic's guide "Zero Trust for AI agents" names this capability "Immutable infrastructure with attestation" and ranks it as Advanced, above the Foundation and Enterprise tiers of configuration integrity.